# Reference: hosts opened by `allow_package_managers`

In Claude Managed Agents (beta), a cloud environment with `limited` networking confines its sandbox to the hosts in `allowed_hosts`. The `allow_package_managers` setting, `false` by default, adds the public registries and code hosts below when set to `true`. The list is Anthropic's to maintain, and it can change.

| Ecosystem | Hosts |
| --- | --- |
| Code hosting | `github.com`, `api.github.com`, `codeload.github.com`, `raw.githubusercontent.com`, `objects.githubusercontent.com`, `release-assets.githubusercontent.com`, `gitlab.com`, `bitbucket.org` |
| Node.js | `registry.npmjs.org`, `registry.yarnpkg.com`, `nodejs.org` |
| Python | `pypi.org`, `files.pythonhosted.org` |
| Rust | `crates.io`, `index.crates.io`, `static.crates.io`, `static.rust-lang.org` |
| Go | `proxy.golang.org`, `sum.golang.org` |
| Java | `repo1.maven.org`, `repo.maven.apache.org`, `services.gradle.org`, `plugins.gradle.org`, `plugins-artifacts.gradle.org` |
| Ruby | `rubygems.org`, `index.rubygems.org` |
| PHP | `packagist.org`, `repo.packagist.org` |
| Ubuntu (apt) | `archive.ubuntu.com`, `security.ubuntu.com`, `ppa.launchpad.net` |
| Containers | `registry-1.docker.io`, `auth.docker.io`, `production.cloudflare.docker.com`, `download.docker.com`, `ghcr.io` |

## What access to these hosts includes

Reaching a host is not limited to downloading from it. An environment decides by host and ignores the kind of operation, so the sandbox may send an allowed host any request, using whatever credential the command provides. That covers uploads: a `git push` or a package publish is a permitted request once the destination is allowed. Turning on the setting to install dependencies therefore also opens upload paths to the code hosts and registries in the table.

Go's module services, such as `proxy.golang.org`, are the exception to this rule. They accept only some `GET` and `HEAD` requests from the sandbox.